**Any advice for very long reference files in a skill?**

Yes, the skill-development skill in Anthropic's plugin-dev toolkit has a best practice for this case. When files in a skill's `references/` directory are large, which it defines as more than 10k words, it recommends including grep search patterns in `SKILL.md`. The `references/` directory is where a skill keeps documentation that Claude loads into context as needed, and `SKILL.md` is the skill's required instruction file. The search patterns therefore go in `SKILL.md` itself, and the recommendation is tied to that threshold of more than 10k words.